Users of a meeting-notes app can attach as many past transcripts as they like before asking Claude a question. The developer wants a live size meter beside the send button, so people can see how big the request has become. His current meter multiplies the word count by a number he found through trial and error.

Token counting in the Claude API replaces that estimate. It determines the total number of tokens, the units in which Claude's input is measured, in a message before that message is sent to Claude. The app can count the assembled request whenever a transcript is added or removed and display the result.

Anthropic added token counting on November 1, 2024. The Token counting API became available without a beta header on December 17, 2024, so a current integration doesn't have to send one.